**Is there a quick way to have Claude Code review its own changes before I look at them?**

*I keep finding duplicated helpers and ignored house rules in the diffs. Do I need to install a plugin for this?*

You don't need a plugin. `/simplify` is a bundled skill that ships with the Claude Code CLI. Append it to a prompt so that it runs once the changes are made:

```
> hey claude make this code change then run /simplify
```

It launches parallel agents that review the changed code for four things in a single pass: reuse, quality, efficiency, and compliance with `CLAUDE.md`, the instructions file your team keeps at the repo root. Run `/help` if you want to confirm what is available in your session.